A learner who wants one course that runs from API requests through to agents, with Amazon Bedrock in its title, can find it on Claude Academy. Between those two ends, the syllabus passes through prompt evaluations, prompt engineering, tool use, Retrieval Augmented Generation, features of Claude and the Model Context Protocol. Before the API material, there is an introduction along with an overview of Claude models. The course is called "Claude with Amazon Bedrock".